**Memo to finance (example, November 2025): which Claude changes touch our invoices?**

Our engineering groups reach Claude models by several routes, and you asked which recent platform announcements affect cost planning. Here is the status by route.

**Claude API, used directly.** The global endpoint pricing that Anthropic introduced on September 29, 2025 did not apply here. Claude API pricing was stated to be unaffected, so that announcement calls for no forecast change on this line.

**Amazon Bedrock and Vertex AI.** These two cloud platforms were the ones that received global endpoint pricing on September 29, 2025, and the owners of those accounts should review it. Separately, the knowledge-base group on Amazon Bedrock can simplify its requests: search result content blocks became available there without a beta header on November 21, 2025. That change was about availability, and the announcement named Amazon Bedrock only.

**Azure.** A new route opened on November 18, 2025 with the launch of Claude in Microsoft Foundry. It brought Claude models to Azure customers, billed through Azure and authenticated with OAuth, and it gave access to the full Messages API. If a group adopts it, that usage falls under Azure billing.

**Model choice.** The group that processes support transcripts in bulk has asked to evaluate Claude Haiku 4.5. Anthropic launched it on October 15, 2025 as its fastest and most intelligent Haiku model, with near-frontier performance. The launch named cost-sensitive deployments requiring strong reasoning as an ideal use, alongside high-volume processing and real-time applications. The transcript job is both high in volume and sensitive to cost, so the evaluation is approved.